# Glossary for calling Claude on Amazon Bedrock's `bedrock-runtime` endpoint

**Base model ID.** The identifier of a Claude model with no routing prefix, such as `anthropic.claude-opus-5-6`. Boto3, the AWS SDK for Python, returns the base IDs of every Claude model available through Bedrock from `list_foundation_models(byProvider="anthropic")`. In most AWS regions, a request that passes a bare base ID fails with HTTP 400.

**Inference profile ID.** A prefix, a period and the base ID, as in `global.anthropic.claude-opus-5-6`. This is the value that you pass to call a model. To see which ones a region lets you call, run `aws bedrock list-inference-profiles --region us-west-2` with your own region substituted.

**Default AWS credential providers.** The places where Anthropic's Python and TypeScript `AnthropicBedrock` clients can find keys when the constructor receives none. Examples are `~/.aws/credentials` and the `AWS_ACCESS_KEY_ID` and `AWS_SECRET_ACCESS_KEY` environment variables. The alternative is to pass `aws_access_key` and `aws_secret_key` in Python, or `awsAccessKey` and `awsSecretKey` in TypeScript.

**Session token.** The extra value that accompanies temporary AWS credentials. Its constructor name is `aws_session_token` in Python and `awsSessionToken` in TypeScript. cURL carries it in a header: `-H "x-amz-security-token: $AWS_SESSION_TOKEN"`.

**Request signing.** cURL signs a Bedrock call when given `--aws-sigv4 "aws:amz:us-west-2:bedrock"` together with `-u "$AWS_ACCESS_KEY_ID:$AWS_SECRET_ACCESS_KEY"`. A model ID with a colon in it, such as Claude Haiku 4.5's `anthropic.claude-haiku-4-5-20251001-v1:0`, calls for cURL 8.9.0 or later, which signs that path correctly.

**Covered Model.** A model with a data retention requirement that you must satisfy before you call it on Bedrock. Claude Opus 5.6 is one. Covered Models require 30-day data retention unless you qualify to use them with zero data retention.